Full Skill instructions are loaded on demand in the Claude Messages API. For every Agent Skill (a folder of instructions, scripts and resources) named in a request's `container` parameter, the starting information is only the metadata placed in the system prompt: a name and a description. Claude does not read the complete instructions up front, and it loads them only when they are needed.